Before opening a merge request for an orchestra's ticketing assistant, a developer notices that her diff adds a package whose name is one character away from a famous one. She expects questions, since reviewers and supply-chain scanners flag unfamiliar package names as possible typosquats, meaning lookalike names imitating a real package.

The package is `httpx2`, and it is legitimate: the `anthropic` Python SDK 1.x depends on it for HTTP. It is the maintained fork of `httpx` by that library's original author, Pydantic publishes it, its repository is `github.com/pydantic/httpx2`, and its version line is 2.x. Whenever an upgrade introduces `httpx2`, one provenance line in the upgrade report answers the question early:

```text
httpx2: the anthropic SDK's own HTTP dependency, the maintained httpx fork by its original author, published by Pydantic (github.com/pydantic/httpx2), version line 2.x
```